A newsroom developer's editing client asks a Model Context Protocol (MCP) server for its template list every minute, just to notice when the copy desk publishes a new one. He would prefer that the server say when something changes.

MCP prompts, the templates a server exposes to clients, have a list changed notification. In specification version 2026-07-28, a server that declared `listChanged` in its `prompts` capability SHOULD send it when the list of available prompts changes. It goes to clients that have opened a `subscriptions/listen` stream with `promptsListChanged: true`:

```json
{
  "jsonrpc": "2.0",
  "method": "notifications/prompts/list_changed",
  "params": {
    "_meta": {
      "io.modelcontextprotocol/subscriptionId": "listen-1"
    }
  }
}
```

The value "listen-1" is the example's subscription ID. His client opens that stream, and when the notification arrives it sends `prompts/list` again to get the updated prompts.